An ERP that offers an API may still charge for it: access is sometimes sold as a separately priced license tier. That caveat accompanies the finding that REST or OData interfaces exist on most plant ERPs, with SAP reachable through OData services and its BTP layer. The products in view are Epicor Kinetic, Plex, Global Shop, JobBoss, E2, Infor M3, Infor CloudSuite/LN, and SAP's S/4HANA and ECC. This assessment comes from the known-systems reference, `known-systems.md`, in the Claude for Manufacturing plugin.